**How to get ready to call the Claude Enterprise project tag endpoints**

Project tags label claude.ai projects with your organization's codes so that Claude Enterprise usage and cost can be reported by code. The feature is in beta. Once your organization has access to project tags, work through these steps before writing Admin API calls.

1. **Have an owner create the tag key.** A tag key is the category you report on, such as `cost_code`. An organization owner creates it on the tags page at https://claude.ai/admin-settings/tags, found under **Organization settings** in claude.ai. Your system then sets each project's value for that key through the Admin API.

2. **Ask the primary owner for an Enterprise Admin API key.** It is created in claude.ai, in the organization that holds the projects.

3. **List every scope before the key is made.** Scopes can't be added to an Admin API key afterward. `GET` requests to the project tag endpoints need `read:project_tags`, and `POST` requests need `write:project_tags`. Include `read:analytics` too if you intend to get project IDs from the Analytics API.

4. **Send the beta header.** Every request to these endpoints must carry `ce-project-tags-2026-10-09` in the beta header. If you make raw HTTP requests, you add it yourself. The SDK and the `ant` CLI send it on your behalf.

5. **Update your tools.** If you use an SDK or the `ant` CLI, install the latest version.